**What happens if I launch the `regulatory-legal` cold-start interview after abandoning it halfway, or after finishing it?**

The `cold-start-interview` skill in anthropics/claude-for-legal has Claude read `~/.claude/plugins/config/claude-for-legal/regulatory-legal/CLAUDE.md` and act on what it finds:

- If the file doesn't exist, the interview starts.
- If it contains `<!-- SETUP PAUSED AT: -->`, Claude greets you and offers to resume from that section.
- If it has `[PLACEHOLDER]` markers but no pause comment, the template was never completed, so Claude offers to start fresh or pick up where the placeholders begin.
- If it is populated, with no placeholders and no pause comment, the plugin counts as configured and setup is skipped unless you pass `--redo`.